**Worked Example: Correcting a Page 1 Bullet**

Suppose Claude is assembling an equity research report under Task 5 (Report Assembly) of the initiating-coverage skill, found in the equity-research plugin of Anthropic's anthropics/financial-services repository. The Task 5 reference requires Page 1 to follow an exact institutional format made up of an "INITIATING COVERAGE" header, a rating box, analyst info, a chart, bullets and a table. A draft bullet, with illustrative content, reads:

"EBITDA margin expanded versus the prior year"

The first defect is the missing metric. Leading with numbers is flagged as critical, so the sentence needs the size of the change and the levels on each side of it. A small margin change is stated in basis points (bps, hundredths of a percentage point), and "versus" gives way to "vs." The corrected line is the one the reference offers as its model:

"EBITDA margin expanded 500bps to 30% vs. 25% in FY2023"

Next comes the bullet's form. Page 1 bullets need a bold header plus specific data, since generic bullets are a listed pitfall. Any further figures follow the same conventions: "$2.5B" for billions, "$250M" for millions, a YoY, QoQ or CAGR label always given, and years marked "2024A" for actual or "2025E" for estimate.

Two checks remain. The 30% and 25% figures must match the Excel financial model exactly, as every number in the report must. If the bullet carries a citation, it has to be a clickable hyperlink, not a plain-text URL, and multiple links across the report get tested to confirm that they work. The reference states that this quality check is not optional.